**Before I write signature verification for Inference hooks, what do people usually get wrong?**

Two errors account for most bugs in AI security servers, the HTTPS services that Claude Enterprise organizations run to answer Inference hooks requests.

The first is hashing the wrong bytes. The HMAC has to cover the request body exactly as it arrived, so compute it before any JSON parsing or re-encoding.

The second is choosing the wrong base64 decoder. The signing secret is whatever follows the `whsec_` prefix, and it uses the standard alphabet, which includes `+` and `/`. The signature in the `webhook-signature` header uses that alphabet too. A URL-safe decoder produces the wrong key bytes whenever the secret contains either character, and most secrets contain at least one.